**I set Opus 4.8 as my advisor in Claude Code and got a note that it "will not activate." Did the setting fail?**

The setting was saved, but the advisor isn't being used for your main model. Claude Code ranks models, and when the advisor model ranks below the session's main model, it keeps your selection without attaching the advisor to the main model's requests. With Sonnet 5.5 as the main model, the output looks like this:

```text
Advisor set to Opus 4.8
Note: Opus 4.8 is less capable than the current main model (Sonnet 5.5), so the advisor will not activate. Choose a more capable advisor, or switch to a smaller main model.
```

The first line confirms the selection, and the second explains why it stays inactive. Opus 4.8 ranks below Sonnet 5.5 from v2.1.287 onward; earlier versions attached it.